**Skill endpoints in the Claude API beta?**

Four endpoints act on skills themselves. Two of them use the collection path `/v1/skills`: a POST there is Create Skill and a GET there is List Skills. The other two use the path of one skill, identified by its `skill_id`: GET is Get Skill and DELETE is Delete Skill.

```
POST   /v1/skills               Create Skill
GET    /v1/skills               List Skills
GET    /v1/skills/{skill_id}    Get Skill
DELETE /v1/skills/{skill_id}    Delete Skill
```

A skill's versions have their own set of beta endpoints, which sit one level deeper under `/v1/skills/{skill_id}/versions`.